To sort asset accounts on a balance sheet, one layout places cash and cash equivalents, short-term investments, accounts receivable (net), inventory, and prepaid expenses and other current assets in the current group. The non-current group holds property and equipment (net), operating lease right-of-use assets, goodwill, intangible assets (net), long-term investments and other non-current assets. This grouping is the balance sheet reference format found in `financial-statements`, a skill of the finance plugin that Anthropic publishes in its knowledge-work-plugins GitHub repository.